**Looking for faster Claude API responses rather than cheaper ones**

A developer whose problem is slow responses from the Claude API will not find the answer in advice aimed at lowering dollars per task. Speed and cost call for different tradeoffs, and several cost techniques, including code execution round-trips, make latency worse. For that reason the August 9, 2026 Claude Cookbook guide on cost optimization left the topic out. Its authors stated that they planned to address latency optimization in a later cookbook.